**Anthropic-run Claude on Google Cloud: where are permissions and audit log types listed?**

Look them up in the reference titled "IAM permissions for Claude Models on Google Cloud (Anthropic managed)". It is dedicated to the offering in which Anthropic operates the Claude API for your Google Cloud project, and it covers three things: permissions, roles, and audit log types. IAM roles are how you grant access, and the ones for this offering are `roles/claude.admin`, `roles/claude.user`, and `roles/claude.viewer`.

Keep it distinct from Claude Models on Google Cloud (Google managed), which Google operates and which uses Agent Platform IAM roles. Both offerings accept Google Cloud credentials, but access to each is granted separately through its own roles, so consult the Anthropic managed reference when you assign access to that offering.